Sofia maintains the script that prepares new laptops for her company's engineers. The script installs a Claude Code plugin, but each new hire still has to work out which of the plugin's settings need filling in. She wants to inspect and set them from the shell.

The command for this is `claude plugin configure <plugin>`, which requires Claude Code v2.1.285 or later. It works on `userConfig` options, the settings that a plugin declares in its manifest. The command does two jobs. It can show an installed plugin's options and which of them are set:

```bash
claude plugin configure formatter@my-marketplace
```

It can also save values piped in on stdin:

```bash
claude plugin configure formatter@my-marketplace --values-stdin < values.json
```

Sofia passes the full `name@marketplace` id in both cases, because this command doesn't accept a bare name.